An architecture firm reviews floor plans with clients in a custom browser app, and its developer must let one person present their display while the others watch. With the Zoom Video SDK for Web, sending and receiving are separate jobs on the media stream `stream`. The video-sdk/web skill in the partner-built Zoom plugin (Anthropic's knowledge-work-plugins repository) starts a share with `stream.startShareScreen(canvas)` and ends it with `stream.stopShareScreen()`. Viewers listen for the `active-share-change` event on `client`:

```javascript
await stream.startShareScreen(canvas);
await stream.stopShareScreen();

client.on('active-share-change', async (payload) => {
  if (payload.state === 'Active') {
    await stream.startShareView(canvas, payload.userId);
  } else {
    await stream.stopShareView();
  }
});
```

When `payload.state` is `'Active'`, `startShareView` shows the share from `payload.userId` on the viewer's canvas. Any other state leads to `stopShareView()`.